Creating, retrieving, listing, updating and deleting LinkedIn drafts from a Claude conversation correspond to five tool names: `create_draft`, `get_draft`, `list_drafts`, `update_draft` and `delete_draft`. Scheduling, unscheduling and publishing correspond to three more: `schedule_draft`, `unschedule` and `publish_draft`. Together these eight are the draft tools of the Taplio plugin, which is listed on the Claude marketplace.